**Hedge deadline and spend**

The hedge deadline is the moment at which an application starts a second attempt at a slow Claude API task, keeping whichever attempt finishes first. It also governs the added cost of hedged requests. Tasks that complete before the deadline incur nothing extra, while every task that reaches it pays for a second attempt. The extra spend thus rises with the share of tasks that get that far. Cancelling the slower of the two attempts brings the cost down.